Step 3 of the `/legal-clinic:client-intake` workflow in Anthropic's legal-clinic plugin is cross-practice-area issue spotting, with five listed cues. "I'm worried about my immigration status" flags an immigration issue, even in a housing intake. A partner's threatening behavior flags domestic violence, family law or a protective order, even in a consumer intake. "I can't work because of my injury" flags a possible benefits or disability claim. "They're taking money from my paycheck" flags garnishment, a consumer/employment overlap. "The landlord said he'd call ICE" flags housing, immigration and a possible retaliation claim.